**Finding out who signed in with Claude**

To learn which person completed a sign-in with Claude (beta), an app has exactly one place to look in the token response. The `access_token`, `scope` and `refresh_token` fields don't identify anyone; only `id_token` does. If that field is missing from the response, check the scopes, because the token endpoint includes it only when `openid` is part of `scope`. An app that needs the person's identity therefore has to request `openid`.